**`CLAUDE_CODE_SESSION_ID` and stdio MCP servers**

`CLAUDE_CODE_SESSION_ID` carries the session ID that Claude Code gives to hooks and to Bash. Version 2.1.163, released on June 4, 2026, changed what stdio MCP (Model Context Protocol) servers get when a session is resumed with `--resume`: they began receiving the same `CLAUDE_CODE_SESSION_ID` as hooks and Bash do.